Claude structured outputs, which accept a JSON schema describing Claude's output, are supported on these model IDs, grouped by family:

* Fable: `claude-fable-5-2`, `claude-fable-5-1`, `claude-fable-5`
* Mythos: `claude-mythos-5-2`, `claude-mythos-5-1`, `claude-mythos-5`, `claude-mythos-preview`
* Opus: `claude-opus-5-6`, `claude-opus-5-5`, `claude-opus-5`, `claude-opus-4-8`, `claude-opus-4-7`, `claude-opus-4-6`, `claude-opus-4-5-20251101`
* Sonnet: `claude-sonnet-5-6`, `claude-sonnet-5-5`, `claude-sonnet-5`, `claude-sonnet-4-6`
* Haiku: `claude-haiku-5-5`, `claude-haiku-4-5-20251001`

Claude 5.5 and earlier models follow different rules and limits in some cases.